A hotel group exports Access Transparency events for all its regional subsidiaries into one file, checks it, and sees every region but one fail. The check used `axt-verify events FILE`, the command of Anthropic's open-source verifier that proves held events are committed in the transparency log (beta).

Each organization has its own log. `axt-verify` fails, with exit status `1`, any event whose `organization_uuid` differs from the UUID passed with `--org`. In an export from a parent organization that spans several child organizations, the events of every other child fail this way.

Split the export by organization first, then verify each part with its own `--org`:

```bash
export ANTHROPIC_COMPLIANCE_ACCESS_KEY="<your Compliance Access Key>"
axt-verify --org <child A UUID> events child-a.json
axt-verify --org <child B UUID> events child-b.json
```

Take each child organization's UUID from the Claude Console.